Silent loss of earlier reasoning is possible when a Claude conversation replays thinking blocks: they can be dropped with nothing in the response to show it. This happens when a particular beta never reaches the platform, so a log with no drop reports is no evidence of a clean history. Before trusting such a log, confirm that the request carried `thinking-binding-controls-2026-08-01` in the form the platform reads. Only then does the response contain `input_transformations`, where the drops are listed.